**Redoing one part of a product-legal profile**

When only one part of a practice profile needs revisiting, a full re-interview is unnecessary. Users of Anthropic's Product Counsel Plugin have two routes: open the config file that holds the profile and edit it by hand, or rerun the interview for just that part by naming it after the `--redo` flag:

```
/cold-start-interview --redo <section>
```

Both routes are listed in the note Claude gives after writing the profile, as specified by the cold-start-interview skill of the product-legal plugin in the claude-for-legal repository.